**Once I'm a WG Member in an MCP group, is that permanent? I might be away for four months.**

Active status can lapse. SEP-2149, the Model Context Protocol's Final group governance proposal created 2025-01-15, moves WG Members who do not participate for 3 consecutive months to emeritus status. Four months with no participation would therefore make you emeritus, and you may return by demonstrating renewed participation. WG Member is the group-specific level for sustained contributors with demonstrated expertise, and it carries two standing responsibilities. You continue contributing in good faith, and you keep your name, organization and Discord name maintained in that group's member list.